**Q: If I choose the MXC backend in srt and my Windows machine can't handle it, will it quietly switch to the other backend?**

It will not. In the Anthropic Sandbox Runtime (srt), `windows.backend` is either `'mxc'` or `'srt-win'`, and it defaults to `'srt-win'`. When `'mxc'` cannot run the configuration on the host, `initialize()` throws a `WindowsSandboxError` with the code `backend_unsupported`. Nothing falls back from one backend to the other, so your calling code decides what to try next.

As for where the setting belongs, Windows-only settings live under the `windows` key. The cross-platform `filesystem` and `network` blocks apply on Windows as well, so those stay where they are in your configuration.